**Finding an old or archived chat with Claude**

Suppose a user of Claude Desktop on third-party (3P) asks Claude, from either a chat or a task, to look up an archived conversation or show recent ones. Claude can locate chats, tasks, and archived sessions, list the recent chats and tasks, and read one. Project boundaries hold during the lookup, and runs of scheduled tasks stay out of it. The mechanism with this scope is the search, as distinct from the list of tasks.